Whether a marketing plugin can alter an ad account without asking is a practical question for anyone connecting it to Claude. One Claude marketplace listing answers it directly: analysis is read-only, and a change needs the user's OK. That listing, which also offers campaign management and social posting, belongs to the Supermetrics Ads & Marketing Analytics plugin.